**What counts as an "error" in a `/claude-api build-eval` runner, and what do I log for it?**

An error is an attempt against your Claude app that failed before yielding something scorable. Typical causes are an API error that persisted after retries, an exception in a tool, a case hitting its wall-clock ceiling, a crashed grader, or a mismatch between the model you requested and the model that served the response.

These attempts go in the `errors.jsonl` sidecar file, one line per failed attempt. Every line records the failure class and the retry count. When the call itself completed, the line also carries `model` and `usage`. In the eval report, each variant (a version of the app being compared) shows its error count beside its case count.